**Q: Zero bytes free, and the session volume I need to drop holds files I want. Linux host, self-hosted Claude Managed Agents on Docker Compose. Can I rescue them?**

Yes, by reading them straight from the volume's mount point, because copying through a container fails on a full disk. With the session's container stopped, write an archive to a different disk:

```bash
(umask 077 && sudo tar \
  -C "$(docker volume inspect -f '{{.Mountpoint}}' <volume-name>)" \
  -cf - . > <file-on-another-disk>)
```

Check and unpack the copy. The backup is optional, but it has to come before the removal, which permanently deletes the volume's files:

```bash
docker volume rm <volume-name>
```